A developer who leaves a Claude Code session running on their own computer can steer it from Claude Mobile or from claude.ai/code. In a Claude Enterprise organization, a member set to "Custom" needs two capabilities from their custom roles for this. The prerequisite is Claude Code cloud sessions, and the capability that enables the control itself is Claude Code remote control.